A platform that retrieves its end customers' user profiles from the Claude API and sees no program status on any of them should consider whether Anthropic has enabled programs for its organization. Without that enablement, the keys in each profile's `programs` field are still present, but each one holds `null`. That value is distinct from a `rejected` status: it marks a program for which Anthropic has nothing to report.